`created_at` and `updated_at` are the two timestamp attributes of the `anthropic_beta_rbac_role` data source in the Anthropic Terraform provider. Each is a read-only String containing an RFC 3339 datetime. The first indicates when the RBAC (role-based access control) Role was created, and the second indicates when it was last updated.

```
- `created_at` (String) RFC 3339 datetime string indicating when the RBAC Role was created.
- `updated_at` (String) RFC 3339 datetime string indicating when the RBAC Role was last updated.
```